**The DevRev plugin for Claude**

DevRev is one of the plugins in the Claude marketplace on claude.com, where its listing carries the line "Search and update your company's knowledge graph." The plugin lets Claude interact with a user's DevRev workspace for two stated purposes. One is searching the company's enterprise knowledge graph. The other is managing customer-product relationships.

Four kinds of data are named as falling within the plugin's reach: issues, tickets, enhancements and customer data. The listing says the plugin can both query and update them, so its role covers changing records in the workspace as well as looking them up.

Claude works through tools, which are the named operations a plugin makes available to it. The DevRev listing shows 14 of them. Ten carry the name of a record type, with four for issues, three for tickets and three for enhancements. The other four stand outside those groups:

- `get_part`
- `hybrid_search`
- `get_org_user`
- `fetch_object_context`

The listing gives the tools by name only, without parameters or individual descriptions. Of the 14, `hybrid_search` is the only one with "search" in its name. Customer data, although named among the things the plugin can query and update, has no tool with "customer" in its name. The listing page includes an "Add to Claude" link.